**The moving breakpoint in Claude's automatic caching**

A conversation sent to the Claude Messages API grows at its end while its beginning stays fixed. Prompt caching, which all active Claude models support in both automatic and explicit form, exploits this shape by storing the prefix up to a position called the cache breakpoint. With explicit caching the developer marks that position on a content block. With automatic caching the request carries one top-level `cache_control` field and the system picks the position. Amazon Bedrock (`bedrock-runtime`) rejects the top-level field with a 400 error and needs explicit breakpoints.

The position chosen is the last cacheable block of each request. Suppose the first request holds the system prompt, User(1), Asst(1) and User(2). All of it is written to the cache. The second request appends Asst(2) and User(3), so it reads the system prompt through User(2) and writes only the two additions. The third reads through User(3) and writes Asst(3) and User(4). The application never edits a marker.

Sometimes the final block is not an eligible target. The system then steps backward, without any notice, until it reaches the nearest eligible block. If it finds none, it skips caching.

Entries made this way have a 5-minute TTL (time to live) by default. A 1-hour TTL, charged at 2 times the base input token price, is requested as follows:

```json
{ "cache_control": { "type": "ephemeral", "ttl": "1h" } }
```

Only the placement of the breakpoint is automated. The infrastructure underneath is the one that explicit breakpoints use, which means that pricing, minimum token thresholds, context ordering requirements and the 20-block lookback window are unchanged.